**Briefing: the FullEnrich plugin in the Claude marketplace**

FullEnrich is a plugin listed in the Claude marketplace. Its listing opens with a one-line description: "FullEnrich MCP search, enrichment, and CSV/JSON export for AI agents." MCP stands for Model Context Protocol. The three functions in that sentence are searching, enriching records with contact details, and exporting what comes back as CSV or JSON.

The listing ties each function to a task. Search is for finding prospects. Enrichment covers verified emails and phone numbers, obtained by a method the listing calls waterfall enrichment, which it says draws on 25+ data providers. Export delivers the results. The description of the contact details as verified and the provider count are both claims made in the listing.

Alongside those functions, the plugin includes 9 guided skills, which cover these areas:

1. Prospecting
2. CSV enrichment
3. Outreach
4. Sequences
5. Meeting prep
6. Talent sourcing
7. Lookalikes
8. Org charts
9. Orchestration of a CRM (customer relationship management) MCP

The last item carries two conditions. CRM orchestration is optional, and it works through a CRM MCP that is connected separately from FullEnrich.